**What a prefill does, and where it still works**

A prefill fixes the beginning of Claude's response in the Messages API. You write the opening text in an `assistant` message, put it last in `messages`, and Claude carries on from there. Typical uses are starting in a fixed format and skipping a preamble. The response contains the continuation alone, so the complete output is the prefill joined to the returned `text` value. Support is narrow: the model has to be Claude 4.5 or earlier, and it can't be retired on the platform that you use. Other models return a 400 error.